A hobbyist copies a video library's files into his project folder, writes his first source file, and watches the compiler stop at the top line, saying the header he included doesn't exist. He can see the file on disk.

For the Zoom Video SDK for Linux, the message is "zoom_video_sdk_api.h: No such file or directory". According to the "Common Build Errors" guide in the Zoom plugin, a partner-built Claude plugin in Anthropic's knowledge-work-plugins repository, the fix is to list two folders in CMake's `include_directories`, the command that sets where headers are looked up:

```cmake
include_directories(
    ${CMAKE_SOURCE_DIR}/include
    ${CMAKE_SOURCE_DIR}/include/zoom_video_sdk
)
```

Both entries belong in the call: the project's general `include` folder and the `include/zoom_video_sdk` folder beneath it. The guide classes this as a header include error.